A protocol writer at a small biotech has a draft that says only "give the study drug every cycle," and a reviewer wants to know how much, how often and for how long. The clinical-trial-protocol skill, a Claude Code skill in Anthropic's anthropics/healthcare GitHub repository, addresses this in its Step 3 intervention subskill (`references/03-protocol-intervention.md`). For protocol Section 6.1 it tells Claude to give the dose amount as mg/kg or a fixed mg dose. Weight-based doses also need the calculation method, a body surface area cap (for example "BSA capped at 2.0 m²") and rounding rules. Claude then states the route (IV, PO, SC, IM), the frequency (QD is once daily, BID twice daily, Q3W every 3 weeks) and the duration, including cycle length and number of cycles. The generated protocol is preliminary and is not FDA or IRB approval.